Going from a written description to a shareable URL takes hosting, a database and build tools. The Claude marketplace plugin that links Claude to those resources is Macaly Cloud. Its listing names three things Claude can do once a user has explained what they want: create the website or web app, keep the project's data in a database, and publish the result at an address that can be passed to others.